The smoke test for a travel-itinerary planner passes: Claude answers. Yet the developer, who set the service up to sign in with its workload identity, finds nothing for the call on the **Authentication events** tab in the Claude Console.

That tab shows the token exchanges of Workload Identity Federation, where a JWT-SVID (the short-lived identity token from Idira Secure Workload Access) is traded for an Anthropic access token. A reply with no exchange means that the SDK used another credential, so the test proved nothing about the federation setup.

Unset both of these variables where the planner runs, then try the call again:

```bash
unset ANTHROPIC_API_KEY
unset ANTHROPIC_AUTH_TOKEN
```

The setup works when Claude replies and the tab also shows a successful exchange.